**How long can I hold on to my Fable resets on Ultra?**

Until March 8, 2027 at 11:59 pm PT. That deadline applies to the Fable limit resets given for the Claude Fable 5.2 launch to Max plans, Ultra plans, premium seats on Team plans, and premium seats on legacy seat-based Enterprise plans. Each reset gives back usage spent on Fable models, and any you haven't used by the deadline lapse. Settings > Usage shows the expiry date beside your resets. Canceling or downgrading removes an unused reset sooner. The single reset for Pro plans and standard Team seats has an earlier deadline, November 16, 2026 at 11:59 pm PT.